**Worked example: reading the token counts of a research agent on Claude Opus 4.8**

A developer runs a tool loop on the Claude API with these settings on every request, plus server tools, the advisor tool and context management:

```json
{
  "model": "claude-opus-4-8",
  "max_tokens": 16000,
  "thinking": {"type": "adaptive"}
}
```

**Observation 1: five requests produce far more than 16,000 tokens in total.** That is expected. Each request in a tool loop has its own `max_tokens`, which thinking and text share. To aim at a total for the whole loop, the developer sets a task budget. `max_tokens` stays as the hard limit on output.

**Observation 2: one response reports `usage.output_tokens` above 16,000.** That request used server tools, and such a request can call the model more than once, so the reported count can pass `max_tokens`.

**Observation 3: compaction runs.** When a request uses `compaction` or a `compact_20260112` edit, the summary call takes its thinking setting from the request and works within `max_tokens`. Here that means adaptive thinking inside the 16,000 limit.

**Observation 4: the advisor tool.** With the advisor tool in `tools`, the `thinking` value above governs the executor only.

**Observation 5: deleting `thinking` triggers a 400 error.** Claude Opus 4.8 runs with thinking off when the field is absent. The agent's `context_management` includes thinking block clearing, which returns a 400 error whenever thinking is off. The developer only wanted responses free of thinking text, so the fix is to restore `thinking` with `display` at `"omitted"`.